**My first call shows a big "creation" number and the second shows a big "read" number. Is that expected?**

*I just started with prompt caching on the Claude API and sent the same long manual twice.*

Yes, that pattern means caching worked. Both fields count tokens that sit before your cache breakpoint, the point up to which the prompt is cached. `cache_creation_input_tokens` reports tokens written to the cache when a new entry is created, so it counts writes, as on your first call. `cache_read_input_tokens` reports tokens that were already cached and were retrieved for this request, so it counts reads, as on your second call. Tokens after the last breakpoint appear in neither field; those are reported in `input_tokens`.